**Our policy tells people to check whatever Claude produces, but honestly half of them don't know what good checking looks like. Is there training for that?**

There is. The AI Fluency for nonprofits course treats checking AI output well as a skill and teaches it under the name Discernment. Claude Academy's tutorial on nonprofit AI use policies recommends pointing staff to that course.

The tutorial's example policy also attaches a deadline. Directly after its human-review rule, it says that staff who use AI complete the AI Fluency for nonprofits course in their first 30 days. The example text comes from a fictional organization, Riverbend Community Services, and is meant for you to adapt.